**`added_as_context` on text blocks**

`added_as_context` is a boolean on `text` blocks returned by the Claude Compliance API's Get chat messages endpoint, with a default of false. True means the block was added to a human message as context for the assistant and the user did not type it in the message box. False does not mean that the user typed the text. The field is always false on the last text block of a message, on assistant messages, and on messages sent before 2026-10-09.